**Q: I added a plugin from the directory on the Claude website. I figured that means it only works in the browser, so do I have to install it again for Claude Code and Cowork?**

No. Clicking "Add" on a plugin in Claude's directory saves it to your Claude account. Its skills and commands are then available in three places:

- Chat, both on the web and in the Chat tab in Claude Desktop
- Cowork
- Claude Code sessions signed in with the same Claude account

Pay attention to the condition on Claude Code. The session has to be signed in with the same Claude account that you used when you added the plugin.